**My team left a bunch of comments on a Google Doc. How do I get Claude to look at that feedback?**

Ask about the comments in your message. With the Google Drive connector turned on in the conversation, Claude can read the comments in a Google Doc, and the way to have it do so is to mention them in your request. You might write, "Read the comments in the onboarding design brief and summarize the feedback."

The same approach works for comments in a Google Sheet or a Google Slides file. As with anything Claude reads through the connector, the file has to be one that your signed-in Google account can open.